A 400 `invalid_request_error` on creating or updating a Claude Managed Agents agent can come from the size or contents of a web tool's domain filter. The same error appears on session create or update calls that include `tools`. Three things to check are the entry count (at least 1, at most 64), the length of each entry (255 characters maximum, and not zero), and repeated entries, which are refused within one list. These limits apply separately to each `allowed_domains` or `blocked_domains` list configured for `web_search` or `web_fetch`.